# Timeline of a Zoom Linux bot, from startup to raw media

The quick start in the Zoom plugin's `meeting-sdk/linux` skill (anthropics/knowledge-work-plugins) takes a C++ bot built on the Zoom Meeting SDK for Linux through four stages. The later stages run inside callbacks, which are functions that the SDK invokes when an event occurs.

**Stage 1, startup.** The program includes `zoom_sdk.h` and uses `USING_ZOOM_SDK_NAMESPACE`. It fills an `InitParam` with `strWebDomain = "https://zoom.us"`, `enableLogByDefault = true` and `rawdataOpts.audioRawDataMemoryMode = ZoomSDKRawDataMemoryModeHeap`, then calls `InitSDK(init_params)`. Authentication follows: the JWT goes into `jwt_token` on an `AuthContext`, `CreateAuthService(&auth_service)` creates the service, and `auth_service->SDKAuth(auth_ctx)` submits the context.

**Stage 2, authentication returns.** In `onAuthenticationReturn(AuthResult ret)`, the bot joins only when `ret == AUTHRET_SUCCESS`. It sets `userType` on a `JoinParam` to `SDK_UT_WITHOUT_LOGIN`, completes `meetingNumber`, `userName`, `psw`, `isVideoOff` and `isAudioOff` under `param.withoutloginuserJoin`, and calls `meeting_service->Join(join_param)`.

**Stage 3, the bot is in the meeting.** When `onMeetingStatusChanged` reports `MEETING_STATUS_INMEETING`, the bot fetches the recording controller and checks whether raw recording can start. `StartRawRecording()`, which enables raw data access, runs only if that check returns `SDKERR_SUCCESS`.

**Stage 4, subscription.** Audio and video are subscribed afterwards, each with a delegate object supplied by the bot. Video goes through an `IZoomSDKRenderer` set to 720P.

```cpp
void onMeetingStatusChanged(MeetingStatus status, int iResult) {
    if (status == MEETING_STATUS_INMEETING) {
        auto* record_ctrl = meeting_service->GetMeetingRecordingController();
        if (record_ctrl->CanStartRawRecording() == SDKERR_SUCCESS) {
            record_ctrl->StartRawRecording();

            auto* audio_helper = GetAudioRawdataHelper();
            audio_helper->subscribe(new MyAudioDelegate());

            IZoomSDKRenderer* video_renderer;
            createRenderer(&video_renderer, new MyVideoDelegate());
            video_renderer->setRawDataResolution(ZoomSDKResolution_720P);
            video_renderer->subscribe(user_id, RAW_DATA_TYPE_VIDEO);
        }
    }
}
```